**Q: Base URL for the Zoom Commerce API? I assume it's `https://api.zoom.us/v2`.**

That is correct. The Commerce reference in the partner-built Zoom plugin (in the anthropics/knowledge-work-plugins repository on GitHub) lists `https://api.zoom.us/v2` as the base URL. The Commerce endpoint paths all sit under `/commerce/`, so a full request URL is the base URL followed by the path. For example, the operation `getAllOrders`, which gets all orders for a Zoom partner, has the path `/commerce/orders`:

```
GET https://api.zoom.us/v2/commerce/orders
```

For authentication details, the Commerce reference points to a separate file, `authentication.md`, in the same references folder.